The effort parameter is not supported by every Claude model. A model with no default effort value does not support it. These five models each have a default on the Claude API:

| Model | Default effort |
| :---- | :---- |
| Claude Fable 5.2 | `high` |
| Claude Opus 5.6 | `medium` |
| Claude Sonnet 5.6 | `medium` |
| Claude Sonnet 5.5 | `high` |
| Claude Haiku 5.5 | `medium` |

Effort controls thinking depth, latency and cost.